On the host, the server certificate and its key sit in `./data`, yet the tunnel's proxy looks for them under `/data`. A read-only volume on the `mcp-proxy` service bridges the two locations in the MCP tunnels quickstart for Claude Platform, a research preview feature:

```yaml
volumes:
  - ./data:/data:ro
```

Because the proxy reads from inside its container, `config/mcp-proxy.yaml` uses container paths, written as `cert_file: /data/tls.crt` and `key_file: /data/tls.key`.